Fatima maintains a reporting job for a translation agency, and it labels the author of each saved version in a memory store on Amazon Bedrock. Her code branches on the kinds of writer she has seen so far. During review a teammate asks what happens when a value turns up that matches none of the branches.

The Amazon Bedrock Memory Versions API reference, which is in beta, answers this in its description of `BetaManagedAgentsBedrockMemoryActor`, the union type that records who wrote a memory version: "Treat a `type` you don't know as an unknown writer."

Fatima therefore adds a fallback branch. A `type` she recognizes, such as `session_actor` for a write through a memory tool, gets its own label. Any `type` she doesn't recognize is reported as an unknown writer, and the job does not assign it to one of the familiar kinds.